When a browser window changes size, the Zoom video quality being requested can be adjusted to fit the container. With `rect` holding the result of the container's `getBoundingClientRect()`, both width and height must meet a threshold: 1920×1080 for 1080p, 1280×720 for 720p, with 360p otherwise.

```javascript
if (rect.width >= 1920 && rect.height >= 1080) {
  stream.attachVideo(userId, VideoQuality.Video_1080P);
} else if (rect.width >= 1280 && rect.height >= 720) {
  stream.attachVideo(userId, VideoQuality.Video_720P);
} else {
  stream.attachVideo(userId, VideoQuality.Video_360P);
}
```

The partner-built Zoom plugin for Claude runs this check inside a window `resize` listener in its HD video resolution guide.